Message Batches, the batch processing feature of the Claude API, takes many Messages API requests and runs them asynchronously. Each request in the batch produces one result of its own. A developer submits the group, lets the batch end, and then reads the results, where every entry corresponds to one submitted request. In the Python SDK the feature lives under `client.messages.batches`: `create` submits the requests and `results` reads the outcome of an ended batch.